`CLAUDE-SECURITY-RESULTS.md` is the markdown report that the Claude Security plugin for Claude Code delivers at the end of a scan. The plugin's report spec calls it "the one artifact written as prose rather than generated," because it is what a human actually reads. The spec names its intended reader precisely: an engineer who owns the scanned code, is busy, and will decide in about ninety seconds whether to act on each finding.